**How files can change unprompted, and scripts can leave the Claude Code sandbox**

A file inside a sandbox-writable folder can be modified or deleted by a Bash command without Claude Code asking first. A script created in that folder isn't confined for good either, since it can execute outside the sandbox later, such as when you launch it or when Claude requests an unsandboxed rerun. These are the warnings attached to the auto-allow mode of Bash sandboxing, labeled "Sandbox commands, with auto-allow" in `/sandbox`.